Revoking access to a Cloud KMS key or Cloud Storage bucket right after changing its setting is a mistake under Enterprise Frontier Safeguards (EFS, in beta) on Google Cloud's Agent Platform. Replacing, removing, or turning off the setting does not end Anthropic's need for that key or bucket, because previously stored data depends on it. Leave the resource functional and the granted access unchanged. The date to wait for appears when the project's data controls are retrieved with the beta data controls API on the Claude API, in the field `expires_at`.